Reading cached prompt tokens cost $0.20 USD per million when the model launched and costs $0.10 USD per million now: that change belongs to Claude Sonnet 5.5 specifically, since cache-read rates on Claude Platform vary from model to model. Anthropic's reported costs for its September 24, 2026, benchmark runs of Claude Sonnet 5.5 rest on the lower, current figure rather than the launch figure, calculated against each run's recorded token counts.